**Q: claude-for-legal Law Student plugin, `study-plan` skill. How do I check progress? And is there a last-minute mode?**

Each has its own flag in this skill from Anthropic's anthropics/claude-for-legal repository:

```
/law-student:study-plan --status
/law-student:study-plan --cram
```

The `--status` flag reports what is scheduled today and this week, your score trend, the subjects that are slipping, and the next scheduled session for each subject. The `--cram` flag forces cram mode, which has three parts: 80/20 prioritization of high-yield topics, daily volume of MBE practice, and a taper in the last 2-3 days. The high-yield ranking rests on how often subjects appeared on past bar exams, and the skill treats past frequency as no prediction of what will be tested.